**Q: Am I right that the commerce-agents example APIs are meant to run with only one worker?**

Yes. The examples in Anthropic's anthropics/commerce-agents repository run one worker, and the reason is where they keep their state. Sessions, carts and staged changes all live in one process's memory, in `demo_common`, the host code that the four example APIs share.

A staged change is a write by the merchant agent, the back-office agent for a business's staff, that is held until a person approves it. Since those pending changes, along with shoppers' carts and sessions, exist only in the memory of that single process, the demos for retail, travel, telecom and entertainment each run with one worker.